**If the Compliance API Activity Feed shows `user_actor` with someone's email, that person definitely did it themselves, right? I assumed anything automated would be `system_actor`.**

That assumption doesn't always hold. The `user_actor` type appears when a signed-in claude.ai or Claude Console user took an action, and it includes `email_address`, `user_id`, `ip_address` and `user_agent`:

```json
"actor": {
  "type": "user_actor",
  "email_address": "user@example.com",
  "user_id": "user_01TuVwXyZaBcDeFgH2JkLmN4",
  "ip_address": "192.0.2.34",
  "user_agent": "Mozilla/5.0..."
}
```

However, a process that Anthropic runs on a user's behalf can also be attributed to that user as `user_actor`, in place of `system_actor` (the type for automated background processing). Seeing `user_actor` alone is therefore not proof that the person performed the action.